Session budgets belong to Claude Managed Agents, and each one caps in dollars the list cost of a single session. The platform meters that list cost for tokens, web searches, and session running time. Enforcement is done by the platform itself, which makes the budget a hard stop on spend, and it works on any model that has a list price. The amount is specified in cents: "500" stands for $5. A deployment gives the same budget to each session that it starts.